**Managing agents through the `/v1/agents` endpoints in Claude Managed Agents**

In Claude Managed Agents, an agent is a persisted, versioned object that holds a model, a system prompt, tools, MCP servers and skills. A session is a stateful interaction that references such an agent by ID. Five HTTP operations manage the agent resource:

| Operation | Method | Path |
|---|---|---|
| Create | `POST` | `/v1/agents` |
| List | `GET` | `/v1/agents` |
| Get | `GET` | `/v1/agents/{id}` |
| Update | `POST` | `/v1/agents/{id}` |
| Archive | `POST` | `/v1/agents/{id}/archive` |

Two details of this table deserve attention. Updating uses `POST` on the same path that `GET` uses for retrieval. Delete is also absent, because agents have no delete operation at all.

Archive is the operation that retires an agent. After `POST /v1/agents/{id}/archive`, the agent is read-only. Sessions that already exist carry on running, but any new session is barred from referencing it.

The step cannot be undone. No unarchive operation exists, and since nothing deletes an agent either, archived is the final state of an agent's lifecycle. A team that tidies its agent list from time to time should therefore never archive a production agent as part of routine cleanup. The damage may be hard to see at first, since sessions in progress are unaffected, yet the application loses the ability to start new sessions on that agent ID and has no call that restores it.